An expense-tracking app turns receipts into records with a vendor, an amount and a category. Its old trick was to begin Claude's reply with an opening brace to push it toward JSON. After a move to `claude-opus-5-6`, that trick, called a prefill, returns a 400 error.

Structured outputs in the Claude Messages API are the alternative when the goal is JSON matching a schema. The developer ends `messages` with a `user` message and uses structured outputs, set through `output_config.format`, which make the response follow the schema.

For the category, an `enum` in the schema restricts the value to fixed options such as travel, meals and supplies. One exception applies: on Claude 5.5 and earlier models, capitalization isn't covered by that restriction, so code for those models should allow for case differences when comparing values.